Twenty significant genes, the first ones in the filtered differential expression table `de_sig`, are displayed per Leiden cluster in the CITE-seq workflow of Anthropic's Bio-Research plugin. The totalVI reference in the plugin's scvi-tools skill converts that slice of the index to a list of gene names and reads expression from the layer of normalized RNA that the trained totalVI model produced. The plotting function is scanpy's `sc.pl.dotplot`.

```python
de_sig = de_rna[(de_rna['is_de_fdr_0.05']) & (abs(de_rna['lfc_mean']) > 1)]

sc.pl.dotplot(adata, var_names=de_sig.index[:20].tolist(), groupby="leiden", layer="totalVI_normalized")
```